A mobile developer allowed `Bash(git push *)` in Claude Code long ago. Working in auto mode, he assumes every command gets reviewed, and then sees a push with a destructive argument go through unchecked.

That follows from `autoMode.classifyAllShell` being at its default of `false`. In that state, auto mode turns off only some allow rules that could run arbitrary code, including tool-wide rules such as `Bash(*)` and interpreter or shell-wrapper prefixes such as `Bash(python *)`. A rule like `Bash(git push *)` is left on, and a matching command can skip the classifier, auto mode's reviewer. An argument that the prefix didn't anticipate can then run without review.

Setting the key to `true` in user or managed settings turns off shell allow rules during classifier review. It requires Claude Code v2.1.193 or later and works differently in a Code Mode session.